A consultant signed Office on her Windows laptop into another account to work on a client's documents. She opens Claude in Office afterwards, finds none of her earlier conversations, and asks whether they were deleted.

They were not. On Windows, the Claude Office add-in's storage path includes the signed-in Office account. A different account means a different profile path, and so a different storage bucket. The `claude-for-msft-365-install` plugin's export documentation calls this change reversible: signing back into the original account brings the history back, with no copying needed.

To see which account folders exist on the machine, she or her administrator can run the plugin's read-only export script with no arguments, which labels each one:

```powershell
.\scripts\export-addin-data.ps1
```